Hannah manages a professional training program whose attendees pick their workshops on her organization's own site. She wants those picks saved in Zoom Events, shown back to her, and removed when someone cancels.

Session reservations are the Zoom Events feature involved, with three endpoints. According to the granular OAuth scopes reference in the partner-built Zoom plugin (in Anthropic's knowledge-work-plugins repository), where each API endpoint is matched to its permission string, listing reservations uses `zoom_events:read:list_session_reservations`. Adding them uses `zoom_events:write:session_reservations`, and deleting them uses `zoom_events:delete:session_reservations`. Each also has a form with the `:admin` suffix:

```
zoom_events:read:list_session_reservations:admin
zoom_events:write:session_reservations:admin
zoom_events:delete:session_reservations:admin
```

Only the listing scope carries the `list_` prefix on its resource name. Hannah's three tasks call for all three scopes.